While building a report for his market research agency, Anders tried to add the figure for newly cached tokens to a running total, and Python complained that it was not a number. He also couldn't find a top-level count of the web searches that Claude had run.

Both values are nested in the results of the Messages Usage API (`usage_report/messages`), part of the Claude Usage & Cost Admin API. `cache_creation`, the tokens cached for reuse, is an object with two fields, `ephemeral_1h_input_tokens` and `ephemeral_5m_input_tokens`, and adding them gives total cache creation tokens. Web search counts are in `server_tool_use.web_search_requests`. For each `result` in a time bucket's `results` list, the Python looks like this:

```python
cache_creation = result.get("cache_creation", {})
created = cache_creation.get(
    "ephemeral_1h_input_tokens", 0
) + cache_creation.get("ephemeral_5m_input_tokens", 0)

server_tools = result.get("server_tool_use", {})
web_searches = server_tools.get("web_search_requests", 0)
```